# Questions and Answers: Zoom MCP Tokens, Scopes and Refreshes

These answers reflect the OAuth setup guide of the `zoom-mcp` skill, part of the partner-built Zoom plugin in Anthropic's knowledge-work-plugins repository.

**Whose Zoom account does the token represent?**
The documented path for the Zoom MCP server is a General app with user-level OAuth, so each person authorizes with their own Zoom account. The plugin's bundled connector, defined in `.mcp.json`, passes the bearer token that results.

**What must the app carry for meeting tools?**
A scope is an OAuth permission, and each tool needs a particular one. `meeting:read:search` covers `search_meetings`, and `meeting:read:assets` covers `get_meeting_assets`.

**Which scope covers semantic search?**
That is `ai_companion:read:search`, which Zoom describes as search across Zoom Meeting, Zoom Chat and Zoom Doc.

**Does one scope handle all recording tools?**
No. `cloud_recording:read:list_user_recordings` is what `recordings_list` needs, and `cloud_recording:read:content` is what `get_recording_resource` needs.

**Can the refresh token be reused?**
The guide says to treat it as single-use. A refresh token is what gets exchanged for a new access token, and every successful refresh can return a new refresh token too. Once a refresh succeeds, the old refresh token should no longer be used.

**How should the new tokens be stored?**
Persist the newly returned refresh token atomically with the new access token, meaning both are written together. The guide also warns against concurrent refresh requests that use the same stored token.